**Troubleshooting: a Claude-powered chat window sits on a spinner, then shows the whole answer at once**

**Symptom.** A user sends a message in a chat application built on the Claude API. The reply area shows a loading indicator for many seconds with no change, and then the full answer appears in one piece.

**Cause.** The application is using a standard, non-streaming request. Its server forwards the user's message to Claude and sends nothing back to the client until the complete response is in hand. Since generating a response can take 10-30 seconds, the user has no feedback during that wait.

**Fix.** Use response streaming, in which text is delivered chunk by chunk as Claude produces it. The Claude Python SDK provides a simplified streaming interface that is used as a context manager. With `client` as the SDK client, `model` as the model name, and `messages` as the conversation, this code prints the reply as it arrives:

```python
with client.messages.stream(
    model=model,
    max_tokens=1000,
    messages=messages
) as stream:
    for text in stream.text_stream:
        print(text, end="")
```

Each pass through the loop receives one chunk of text, and `end=""` keeps `print` from adding a line break between chunks.

**Finish the job on the server.** Printing confirms that chunks are arriving, but the user benefits only when they reach the chat window. Replace the `print` call with code that forwards each chunk to the client application as soon as it comes in. The user then sees the response build up word by word in place of the spinner.